The classic side panel of Claude in Chrome, Anthropic's browser extension, saves a successful prompt as a shortcut. If you still have this panel, click the shortcut icon below the prompt to save it. A shortcut takes the place of a skill, which is the saved workflow that other users create by asking Claude to save a prompt. Shortcuts can also be scheduled.